Notes kept by a construction-scheduling agent pile up in one working folder. When a building is finished, the developer's script copies each note's text, removes the original, and adds a fresh note in another folder, which takes three steps to move one file.

One call is enough. In Claude Managed Agents memory stores (beta), which persist agent notes across sessions, `POST /v1/memory_stores/{memory_store_id}/memories/{memory_id}` modifies a memory by ID. It can change `content`, `path` or both, and changing `path` is a rename. This Python call moves memory `mem` in store `store` to an archive path:

```python
client.beta.memory_stores.memories.update(
    mem.id,
    memory_store_id=store.id,
    path="/archive/2026_q1_formatting.md",
)
```

To mark a note as closed while moving it, the script passes `content` alongside `path` in the same update request.